After a semester of demos, Professor Adeyemi has lost track of what he put online for his web design course. Some projects have placeholder names, and several are no longer needed.

For apps hosted with Ample Computer, a plugin in the Claude marketplace, Claude can tidy this up. The listing says Claude can list, check, rename and delete the user's apps, and four tools carry the app prefix:

- `ample_app_list`
- `ample_app_get`
- `ample_app_rename`
- `ample_app_delete`

He could ask Claude to list everything, check an app he doesn't recognize, rename the ones with placeholder names and delete the leftovers. The plugin's tool list also includes `ample_deploy` and `ample_execution_get`, alongside separate groups of tools for buckets, databases and email.